**Q: My client expects an empty 204 after archiving a deployment, and the parser is choking on a body. What does the archive call actually send back?**

Expect a 200 with a JSON body. In the Claude API's Managed Agents beta, a successful call to the Archive Deployment endpoint, `POST /v1/deployments/{deployment_id}/archive`, responds with HTTP status 200 and a `BetaManagedAgentsDeployment` object.

That object represents the deployment itself: the configured instance of an agent that binds the agent to an environment, credentials, initial events, and an optional schedule. Among its fields are `id`, `name`, `status`, `archived_at`, and `type`, whose value is `"deployment"`. Update your client to treat 200 as success and to parse the body as a deployment object.